**My SSH session in Claude Desktop says `<host> doesn’t have this conversation`. I assume I can hit Start fresh now and get back to the old chat later?**

Hold off on that button. If you select **Start fresh**, the session can't return to the earlier conversation.

The card means that Claude Code didn't find the conversation's saved history, which by default is under `~/.claude/projects/` on the remote machine. Check whether that folder is there for the user you log in as over SSH. If it's missing, restore it, for example by mounting the home directory, and then select **Try again**. If the card keeps returning after that, get Claude Desktop's logs.